A 400 does not always mean the request needs fixing. When Claude Opus 5.6 or Claude Sonnet 5.6 runs through Amazon Bedrock and its structured output never fits the schema, a valid request gets a 400, or its stream gets an `error` event. That event also closes a stream on a message thread once part of the tool call has gone out. In each case the output should be dropped, because this is the same failure that otherwise appears as a 200 with `stop_reason: "schema_enforcement_failed"`, and it deserves the same treatment.